Storage events can stop arriving because of an encryption key problem, even though they concern buckets. While Anthropic can't use your customer-managed encryption key, deliveries of all event types fail for any endpoint with at least one value encrypted by it. You also can't get or delete that endpoint; expect a `500` in most cases. In Claude API organization webhooks (beta), such an endpoint is said to depend on the key.